While testing the email agent demo (anthropics/claude-agent-sdk-demos repository), a QA engineer keeps opening the SQLite database by hand to look at one panel's saved data, overwrite it with test values and wipe it between runs.

The demo's UI State and Components System offers HTTP endpoints for that work. A UI state is a piece of persistent structured data identified by a state ID, and one path serves it with three methods:

```
GET    /api/ui-state/:stateId
PUT    /api/ui-state/:stateId
DELETE /api/ui-state/:stateId
```

`GET` fetches the state, `PUT` updates it and `DELETE` removes it. The engineer replaces `:stateId` with the real ID, so a state called `my_state` is fetched with `GET /api/ui-state/my_state`. The path segment is the singular `ui-state`, whereas the plural `/api/ui-states` lists all states.